A nightly sync tool at a publishing house caches the IDs of files in claude.ai projects. One morning it reports a manuscript as deleted because the download returned 404, although the editors can still open the file.

The explanation lies in the new projects experience, where a project is one ongoing conversation coordinated by Claude and `is_coordinated` is `true`. In these projects, each save of a file gives it a new ID, and the Compliance API then returns 404 for the previous ID. That 404 does not mean the file is gone.

When a cached ID fails this way, the tool should call List project attachments again for that project, take the file's current ID from the response and retry with it. These endpoints serve Claude Enterprise organizations and need a Compliance Access Key with `read:compliance_user_data`.